Code Review, a Claude Code feature, gives admins several ways to control spend and usage. Monthly organization caps define the total monthly spend across all reviews. Repository-level control enables reviews only on the repositories the admin chooses. An analytics dashboard tracks pull requests (PRs) reviewed, acceptance rate and total review costs.